# Worked Example: A Zoom Product Demo with Registration

A developer wants a one-hour demo that attendees sign up for in advance. The Zoom plugin in Anthropic's `knowledge-work-plugins` GitHub repository (`partner-built/zoom-plugin`) covers this case in the meeting lifecycle example of its `rest-api` skill. Registration is one of three common Zoom REST API patterns shown there, alongside a recurring series and a PMI (personal room) meeting. Each pattern hands its object to the same `createMeeting(accessToken, meetingData)` helper, which POSTs it to `https://api.zoom.us/v2/users/me/meetings`, returns the parsed response and throws an error on failure.

The demo is a scheduled meeting, `type: 2`. Within `settings`, `approval_type: 0` gives automatic approval and `registration_type: 1` has attendees register once. The sample adds `meeting_authentication: false`. The code below joins that object to the example's error sorting:

```javascript
const meetingWithRegistration = {
  topic: 'Product Demo',
  type: 2,
  start_time: '2025-03-15T14:00:00Z',
  duration: 60,
  settings: {
    approval_type: 0,  // Automatic approval
    registration_type: 1,  // Attendees register once
    meeting_authentication: false
  }
};

try {
  const meeting = await createMeeting(accessToken, meetingWithRegistration);
  console.log('Registration URL:', meeting.registration_url);
} catch (error) {
  if (error.message.includes('Invalid field')) {
    console.error('Validation error:', error);
    // Check start_time format, type value, etc.
  } else if (error.message.includes('User does not exist')) {
    console.error('Invalid userId');
  } else {
    throw error;
  }
}
```

On success, the sign-up link comes from the create-meeting response itself, in the `registration_url` field.

On failure, the text of the message decides the branch. `Invalid field` is logged as a validation error, and the developer then checks things such as the format of `start_time` and the value of `type`. `User does not exist` is reported as an invalid `userId`. Any message that matches neither string is thrown again for the calling code to handle.